The pitch-deck skill in anthropics/financial-services caps its validate-and-fix loop at three cycles and tells Claude not to continue indefinitely, because some issues, such as font rendering and complex shape alignment, may require manual intervention in PowerPoint. If issues remain after three cycles, Claude lists each unresolved issue with its slide number and description, explains what was attempted, and delivers the file with this disclaimer: "The following issues could not be resolved automatically: [list]. Manual review required."